`ir_swap` in list mode is the first tool call that the LSEG plugin's `/analyze-swap-curve` command asks Claude to make. It belongs to the second step of the workflow, titled "Discover Swap Templates". Claude passes the currency and, if the user gave one, the reference rate index. From the response it extracts three things: the available template references, the index details and the conventions. The plugin is partner-built and lives in anthropics/financial-services.